# Change review: retiring the "Design Beta" group in Claude Enterprise

**Proposed change.** Delete the Design Beta group in User management. The group is one of the role-based access control groups that plugin installation settings refer to, so the review checked plugin access with the Plugins API.

**Finding 1: the group's settings disappear.** Deleting a group removes its installation settings from every plugin. Former members then get the most permissive setting among their remaining groups that hold one, ranked `required`, `auto_install`, `available`, `not_available`. Those in no such group get the organization-wide value.

**Finding 2: access can move in either direction.** A group's setting replaces the organization-wide value, even when it is weaker. One plugin is `required` organization-wide while Design Beta holds `available`, so members whose only setting comes from Design Beta get `available` today and will get `required` afterward. A second plugin is `not_available` organization-wide with `auto_install` for the group, so it will be hidden from those members. If that pilot should graduate, set the organization-wide value first and then remove the group's setting.

**Finding 3: member-owned plugins need a separate look.** Installation settings apply to organization-owned plugins only. A member-owned plugin is governed by shares, which its owner grants in claude.ai to every member, to a group, or to named members. `GET /v1/organizations/plugins/{plugin_id}/shares` lists them, but the API cannot change them, so any adjustment is a request to the owner.

**Caveat on the share list.** It may overstate current access. Shares of a kind that the organization has turned off in its claude.ai settings still appear and grant nothing while the setting is off, and the list does not show whether it is.